SDK middleware order matters when tracing client-side fallback, the beta Claude Platform feature that retries refused requests on listed fallback models. Any middleware registered later than the fallback middleware sees every request. That makes the later position the right one for a logger: register the fallback middleware first and the logging middleware second, and each attempt gets recorded.